# How to Stream Zoom RTMS Audio to Deepgram

These steps follow the Deepgram example in the RTMS skill of the Zoom plugin (anthropics/knowledge-work-plugins), which sends audio from the `@zoom/rtms` SDK to Deepgram for live transcription.

1. Import the SDK with `import rtms from "@zoom/rtms"` and `createClient` from `@deepgram/sdk`. Build the Deepgram client with `createClient(process.env.DEEPGRAM_API_KEY)` and store it as `deepgram`.
2. Register `rtms.onWebhookEvent(({ event, payload }) => ...)`, return early unless the event is an RTMS start event, and create `new rtms.Client()`.
3. Set the audio format. In `setAudioParams`, `codec: 1` selects L16 (PCM), `sampleRate: 1` selects 16kHz, `channel: 1` selects mono and `dataOpt: 1` selects the mixed stream.
4. Open a live connection, wire up the handlers, and join last.

The handler body for steps 3 and 4 is:

```javascript
client.setAudioParams({ codec: 1, sampleRate: 1, channel: 1, dataOpt: 1 });

const connection = deepgram.listen.live({
  model: "nova-2",
  language: "en",
  smart_format: true,
  punctuate: true,
});

connection.on("Results", (data) => {
  const transcript = data.channel.alternatives[0].transcript;
  if (transcript) {
    console.log(`[Deepgram]: ${transcript}`);
  }
});

client.onAudioData((buffer, timestamp, metadata) => {
  connection.send(buffer);
});

client.onLeave(() => {
  connection.finish();
});

client.join(payload);
```

Each audio buffer goes straight to Deepgram through `connection.send(buffer)`, with no accumulation step. Text comes back in the `"Results"` handler, where the example reads the first alternative's transcript and logs it only when it is not empty. Leaving triggers `connection.finish()`. The values passed to `setAudioParams` are codes: `sampleRate: 1` stands for 16kHz and is not a frequency in hertz.